**An old reply shows up after streaming a new thread turn**

If a C#, Go, Java or PHP application streams a turn on a Claude API message thread (beta header `message-threads-2026-08-12`) and then gets the previous answer back, or nothing at all on turn one, a refusal may be the cause. Check the streamed events for `stop_reason: "refusal"`, because that is where the refusal appears. It won't appear in the helper's accessor, which is `thread.LastMessage` in C#, `thread.LastMessage()` in Go, `thread.lastMessage()` in Java and `$thread->lastMessage()` in PHP.